To configure Zoom Room Controller apps through the Zoom Rooms API, an integration sends a POST request to `/rooms/controller/apps/config`, under the base URL `https://api.zoom.us/v2`. Zoom identifies this call by the operation ID `ConfigZoomRoomControllerApps`. The partner-built Zoom plugin's Rooms reference, `rooms.md` in the anthropics/knowledge-work-plugins repository, files it under the Room Apps tag, where no other operation is listed.